**Our plugin is already published as an npm package. How do I point a Claude Code marketplace entry at it?**

Give the plugin's entry in `marketplace.json`, the file that defines a Claude Code plugin marketplace, an `npm` plugin source. A plugin source tells Claude Code where to fetch that one plugin from, and the `npm` type has three fields.

- `package` identifies what to fetch. It can be a registry package name such as `@<SCOPE>/<NAME>`, a name with the version attached such as `@<SCOPE>/<NAME>@2.0.0`, or an `https` link to the package's tarball file.
- `version` selects the release when `package` is a name with no version attached.
- `registry` is a registry URL, for a package that isn't on the default registry.